# The environment as a fallback source of Claude API credentials

In the Anthropic SDKs for API version `2026-10-21`, the environment supplies a credential only when code supplies none. The C# v13 client, the Go v2 client and the `fromEnv()` method of the Java v3 builders then take the first of these that is set:

1. `ANTHROPIC_API_KEY`
2. `ANTHROPIC_AUTH_TOKEN`
3. `ANTHROPIC_PROFILE`
4. the workload identity federation variables
5. the active profile on disk

If the first two are both present, the key is used and a warning appears once. C# writes it to stderr, Go logs it, and Java prints it to `System.err`.

Java widens the meaning of "environment": the system properties `anthropic.apiKey` and `anthropic.authToken` belong to it. An empty key or token in either a property or a variable is regarded as unset, whereas `fromEnv()` in v2 accepted the empty value as the credential.

A credential given in code ends the search before it begins. A C# v13 client that receives one reads no credential variable and no profile on disk. Naming a profile is equally firm, since `AnthropicCredentials.Resolve(profile: "name")` now yields that profile's credentials even with `ANTHROPIC_API_KEY` or `ANTHROPIC_AUTH_TOKEN` set. On a Java v3 builder with a credential set, `fromEnv()` adds no other, regardless of which call comes first. Java v2 could send what `fromEnv()` found alongside the explicit value or instead of it.

Two Go variables moved toward wider effect. `ANTHROPIC_CUSTOM_HEADERS` and `ANTHROPIC_WEBHOOK_SIGNING_KEY` reach every client that `anthropic.NewClient` builds in v2, while v1 read them only when neither the environment nor a profile on disk held a credential.